**At what point do I hand over the file location in Python?**

*I've got an agent and a self-hosted environment created with the Python SDK. Do I tell the worker about the data file, or the session?*

The session. With Claude Managed Agents (beta), you attach the reference through the `metadata` argument when you create it:

```python
session = client.beta.sessions.create(
    agent=agent.id,
    environment_id=environment.id,
    metadata={"input_file": "s3://my-bucket/data.csv"},
)
```

Here `agent` and `environment` are your existing objects, and `input_file` maps to the S3 path. This call records the location without moving any data, because Anthropic doesn't mount files into self-hosted sandboxes. Your spawn script or `--on-work` handler later calls `GET /v1/sessions/{session_id}`, reads `metadata`, and stages `data.csv` into the working directory before any tool runs.